**When a claude.ai plugin counts as a dependency in Claude Code**

A claude.ai plugin, one that a user enables from their claude.ai account, can meet another plugin's dependency entry in Claude Code under one condition: the dependent plugin must also load from claude.ai. If the dependent plugin loads some other way, the claude.ai plugin doesn't meet the entry. Authors who direct users to turn a plugin on from claude.ai should add a second instruction, either to turn the dependency on there too or to install it from its marketplace.